Zod is optional when TypeScript code asks the Claude API for schema-shaped JSON through structured outputs. A project that has not installed Zod can write the schema as ordinary JSON Schema and still call `client.messages.parse()`, getting back a response that matches the schema. The piece of the Claude TypeScript SDK that allows this is `jsonSchemaOutputFormat()`, whose return value fills `output_config.format`.

```typescript
import { jsonSchemaOutputFormat } from "@anthropic-ai/sdk/helpers/json-schema";

const client = new Anthropic();

const format = jsonSchemaOutputFormat({
  type: "object",
  properties: { city: { type: "string" } },
  required: ["city"],
  additionalProperties: false
} as const);

const response = await client.messages.parse({
  model: "claude-opus-5-6",
  max_tokens: 1024,
  messages: [{ role: "user", content: "Extract the city: the meeting is in Lisbon." }],
  output_config: { format }
});
```